**Repeated `requires_action` idles for one open call**

`requires_action` can appear on several `session.status_idle` events for the same tool call in a Claude Managed Agents (beta) session with async tools. It happens when nothing else is running while the client's tool does its work. For example, the session can go idle right after the call, run again to answer a message, and go idle once more with the call still open. If the client has already started that call, none of these idle events needs any action.